Taking the pressure off a cold prospect can draw an answer where earlier follow-ups did not. A short sign-off along the lines of "I'll leave it here, reach out anytime" is said to bring in more replies than either of the two middle touches of a four-message sequence. That claim concerns message 4, the final step of the cold outreach pattern, and it is made by outreach-composer, a skill that Anthropic includes in its Small Business plugin.